An engineering manager receives feature requests as tickets from business colleagues on monday.com. He wants agents to work on the code and wants to know where that work runs and how results return. monday's Claude Coding integration covers this. Teams connect Claude in the monday dashboard, then plan tasks and assign them to agents. Claude Managed Agents executes the work in the customer's own environment. Results and updates land back on the ticket before the task hands off to the next agent or to a human for review. claude.com's August 2026 article describes the flow as running from business need to working code and back to the business user.